# Decision guide: fail open or fail closed on the Claude apps gateway spend check

When spend limits are enabled, the Claude apps gateway checks a developer's spend by querying Postgres, and it waits two seconds at most. An administrator decides what an inference request gets when Postgres is unreachable or that timeout expires.

| | Fail open | Fail closed |
| - | - | - |
| How to select it | Default | Set `enforcement.fail_closed_on_error: true` |
| The request | Proceeds | Rejected with `429 billing_error` |
| What else happens | The gateway logs warnings | The message is `spend limit unavailable` |
| Left out of the response | The `anthropic-ratelimit-unified-*` headers | Period, reset time, and the `retry-after` header |

**Stay with fail open** if keeping developers working through a database problem matters more than checking every request against its cap. Requests go through while the check can't complete, so watch the gateway's logs for the warnings.

**Switch to fail closed** if no request should run without a successful spend check. Tell developers and tool authors what the error means: `spend limit unavailable` reports that the check couldn't be made, and the response gives no reset time or `retry-after` value to wait on.

**Check your routing before relying on fail open.** The setting governs only requests that actually arrive at a gateway replica. Once a load balancer or orchestrator stops sending traffic to the gateway, fail-open behavior has nothing to let through. The `store.readiness_grace_seconds` setting addresses this by keeping replicas passing their readiness check during a short outage. A team that picks fail open for availability should review that setting at the same time.